A car-wash franchise keeps its loyalty-offer agent, its staging experiments, and an unrelated signage tool in separate Claude workspaces. The developer wiring up the loyalty service wants to be sure that whatever it uses to sign in opens only the loyalty workspace.

For Claude Managed Agents (beta), Anthropic recommends that the credential an application uses to call the Claude API reach one workspace. The preferred choice, where it is possible, is a Workload Identity Federation rule enabled in one workspace only. Otherwise, the application should use an API key scoped to one workspace. She therefore tries the federation rule first and treats a workspace-scoped key as the fallback.

One platform needs an extra check. A team on Claude Models on Google Cloud (Anthropic managed) should learn how access through Google Cloud IAM works before relying on workspaces to limit access.